After a year, the team behind a virtual game-night app has decided that the ready-made video screen no longer fits their design. The backend engineer worries that a fully custom interface means throwing away her token service too.

It doesn't. The Zoom plugin's pre-built video UI guide describes migrating from the Zoom Video SDK UI Toolkit to the raw Video SDK, the engine that the toolkit runs on. The team keeps its existing JWT generation, the server code that signs session tokens, and uses the same session and token architecture. What changes is the frontend: the UI Toolkit is replaced with custom UI that the team builds. For the migration steps, the guide points to the plugin's zoom-video-sdk skill, which holds the migration guide. Her endpoint stays as it is while the frontend developers rebuild the screen.